A trainer is preparing a walkthrough for new accounting staff and needs to describe, top to bottom, what they will see when they open the dashboard from the tres-recon-gaps skill in the TRES Finance plugin for Claude Code.

At the top sits a sticky header with the logo and a refresh timestamp badge, which shows the time the page was loaded. Below it come the page title row ("Reconciliation Gaps" plus a subtitle) and 5 summary metric cards in a grid. Next is a toolbar with a search input, 3 selects and an item count pill. The body holds collapsible asset groups, each with a header and a table. Outside the main area are a plug modal overlay, an auto-fill modal overlay and a toast, the notification that appears at the bottom-right.